**What the `2026-10-21` headers belong to**

The date `2026-10-21` appears twice in a request that creates or changes a Claude Tag bundle: once as the API version and once at the end of the beta name. Alongside those two go the API key and the JSON content type:

```
x-api-key: $ANTHROPIC_API_KEY
anthropic-version: 2026-10-21
anthropic-beta: experimental-claude-tag-2026-10-21
content-type: application/json
```

These headers accompany calls to `https://api.anthropic.com/v1/organizations/claude_tag/bundles` and the paths beneath it, such as a bundle's `/credentials`. That URL is the bundles endpoint of the Claude Tag API, a beta open to organizations on a Claude Enterprise plan.